The "Claude Code" role and the "Developer" role are the two Anthropic Console roles to look for when Claude Code reports `API Error: 403 Request not allowed` after a Console login. A Console user who hits this error should confirm that their account holds one of them. Admins assign these roles on the Console's Members page, at platform.claude.com/settings/members.